Deploy on AWS is a plugin in the Claude plugin marketplace that deploys applications to Amazon Web Services (AWS). Beyond the deployment itself, it supplies architecture recommendations and cost estimates, and it performs the deployment through Infrastructure as Code (IaC), meaning that the cloud resources are described in code. The marketplace listing sums it up as "Deploy applications to AWS with architecture recommendations, cost estimates, and IaC deployment."